**Code review: a Claude Code MCP allowlist in managed settings**

The change under review sets `allowedMcpServers`, the list of MCP servers Claude Code may load:

```json
{
  "allowedMcpServers": [
    { "serverCommand": ["npx", "@modelcontextprotocol/server-filesystem", "."] },
    { "serverCommand": ["node", "server.js"] },
    { "serverUrl": "*://mcp.example.com/*" },
    { "serverCommand": ["${TOOLS_DIR}/server"] }
  ],
  "allowManagedMcpServersOnly": true
}
```

**Entry 1.** Our developers launch this server with `npx -y`. Claude Code matches a command argument by argument, in order, so an entry lacking `-y` won't match their configuration. Add `"-y"` after `"npx"`. Anyone who appends another argument, such as `--flag`, will still fall outside the corrected entry.

**Entry 2.** Claude Code doesn't look at the `env` block when matching, so this allows `node server.js` with any environment values, and some variables change what `node` loads at startup. If we want to set those values ourselves, the server has to be defined in `managed-mcp.json`. That file deploys a fixed set, so servers that users configure themselves would stop loading.

**Entry 3.** The description says this server runs on port 8443. The pattern permits any scheme, but each scheme only on its default port, so it misses 8443. Use `https://mcp.example.com:8443/*` for that port alone, or `https://mcp.example.com:*/*` for any port including 443. Local HTTP test servers would need `http://localhost:*/*`, which allows any port on localhost.

**Entry 4.** From Claude Code v2.1.219, a policy entry expands from a pinned environment, so project or user settings files can't redefine `TOOLS_DIR` for this entry, while the server's own configured value expands from the live process environment. The entry does still take whatever value the launching shell holds. Since we rely on this line for enforcement, replace the variable with a literal path.